Cmd+D in Claude Slides, the artifact template for presentations in Claude, duplicates the object, or the slide when focus is in the list of thumbnails. Cmd+B, Cmd+I, and Cmd+U apply bold, italic, and underline on a text box. Cmd+Z undoes and Cmd+Shift+Z redoes. Cmd+Plus zooms in, Cmd+Minus zooms out, and Cmd+0 fits the view to the window. These are the Mac shortcuts; on Windows, Ctrl replaces Cmd, and Ctrl+Y also works for redo.